**Choosing the right Claude Opus 5.5 document for the question**

Two questions about Claude Opus 5.5 lead to two different places. If the question is about safety evaluations or deployment decisions, the document to open is the system card (https://www.anthropic.com/claude-opus-5-5-system-card). If the question is what prompt Claude Opus 5.5 is given on claude.ai and the Claude apps, the answer is on the system prompt page in the Claude Platform release notes (https://platform.claude.com/docs/en/release-notes/system-prompts/claude-opus-5-5). The shared word "system" makes them easy to confuse, yet the card and the prompt page are distinct publications.